**The first month of Claude Managed Agents**

Anthropic launched Claude Managed Agents in beta on April 8, 2026. The product is a fully managed harness for running Claude as an autonomous agent, with secure sandboxing, built-in tools and server-sent event streaming. Developers create agents, configure containers and run sessions through the API, and every endpoint required the `managed-agents-2026-04-01` beta header. Over the following four weeks the harness gained several capabilities.

Memory came first. On April 23, 2026, memory for Claude Managed Agents became available in beta. It used the standard header, so an integration that already sent `managed-agents-2026-04-01` had no additional header to add.

Multiagent orchestration and Outcomes followed on May 6, 2026. Both were beta features, and both again relied on the standard header.

Two other additions on May 6 concerned agents connected to outside systems. Webhooks became supported, and their event types included lifecycle events for sessions and for vaults, the stores of credentials that agents authenticate with. Vault credentials of the `mcp_oauth` type also gained background refresh.

| Date | Capability | Status as announced |
|---|---|---|
| April 8, 2026 | Claude Managed Agents | Beta, `managed-agents-2026-04-01` |
| April 23, 2026 | Memory | Beta, same header |
| May 6, 2026 | Multiagent orchestration | Beta, same header |
| May 6, 2026 | Outcomes | Beta, same header |
| May 6, 2026 | Webhooks | Supported, including session and vault lifecycle events |
| May 6, 2026 | Vault credential background refresh | Supported for `mcp_oauth` |

A developer who wanted memory and multiagent orchestration in one project after May 6, 2026 therefore used one beta header, `managed-agents-2026-04-01`, for both.